While teaching a bootcamp class, Ines wants to show students how Claude Code hunts through an unfamiliar codebase: which expressions it searches for, in which files, and what kind of result it asks for.

She can capture that with a `PreToolUse` hook, which Claude Code runs before a tool call, matched on `Grep`. This tool searches file contents with regular expressions. Its `tool_input` holds `pattern`, an optional `path` (a file or a directory), and an optional `glob` that filters files. The boolean `-i` makes the search case insensitive, and the boolean `multiline` enables multiline matching. The `output_mode` field is `"content"`, `"files_with_matches"`, or `"count"`, and it defaults to `"files_with_matches"`.

```json
{
  "hook_event_name": "PreToolUse",
  "tool_name": "Grep",
  "tool_input": {
    "pattern": "TODO.*fix",
    "glob": "*.ts",
    "output_mode": "content",
    "-i": true
  }
}
```